**Q: We just rewrote the instructions on one of our Claude Tag Bundles while a few sessions were still going in Slack. I assumed those sessions would switch to the new text immediately. Is that how it works?**

No. When you change a Bundle's `instructions` with Update Bundle (`POST /v1/organizations/claude_tag/bundles/{bundle_id}`) in Anthropic's beta Organization API, the change reaches only sessions that start afterward. Sessions that were already running keep the instructions they started with. For a while, then, two sessions using the same Bundle can be working from different instructions: the older one from the previous text and the newer one from your rewrite. To check the rewritten instructions in use, look at a session that began after the update.